The membership coordinator at a community climbing gym has three jobs waiting in Loops: add new members as contacts, tidy a mailing list, and send a transactional email confirming a booking. He wonders how much of this he could hand off from a conversation with Claude.

According to its Claude marketplace listing, the Loops plugin covers all three. The listing says users can manage contacts and mailing lists, send transactional emails, and work with events from within Claude. It also says the plugin gives access to "everything else available through the Loops API," the programming interface of Loops, so the named tasks are not the full extent of its stated reach.

He would add the plugin from claude.com/marketplace/plugins/loops and then tell Claude which of those tasks he wants done, which is how the listing describes using it.